If I define tools with Zod, is a separate schema check before my handler redundant? I've just enabled `eager_input_streaming` and want to avoid double work.

With TypeScript's `betaZodTool`, yes, it is redundant. `eager_input_streaming: true` stops the Claude API from validating the tool's input, so the client must check it against the schema, and two tool runner (beta) helpers do that for you: `betaZodTool` (Zod) in TypeScript, and `@beta_tool` in Python when the decorated function has typed parameters. Neither calls `run` on input that fails validation.

Don't generalize beyond those two. TypeScript's `betaTool()` and PHP's `BetaRunnableTool` pass along whatever was parsed, and Java, Go and Ruby tool definitions let missing required fields through. You should also still wrap the runner loop, because completely unparseable JSON surfaces as an error from its iteration.